An analyst at a regional bus company holds years of ridership records and doubts that an AI chat can take in that much. The obstacle she has in mind is the context window, the limit on how much a model can work with at one time.

Coupler.io makes a claim about this problem in its Claude marketplace listing, under the feature "Analyze big data with AI." The wording is: "Coupler.io MCP enables Claude to handle large datasets without limits, so you get complete insights without context window restrictions." Coupler.io MCP is the listing's name for the component credited with this ability.

The statement is the listing's own claim about the plugin. If it holds for her records, she would connect them through Coupler.io and ask Claude about the whole dataset.